**Timeline: Claude Science moves from a standalone app into Claude**

Claude Science is an Anthropic product in beta that was first reached through its own standalone app. Anthropic's Claude changelog recorded its move into Claude in one entry and one later update, and together they set four dates.

**December 2, 2026.** The changelog announced that access to Claude Science (beta) was rolling out inside Claude, both on the web and in the Claude desktop app. It also said that access via the standalone Claude Science app would close. The rollout was staged by plan: Pro, Max, and Ultra plans came first, and Team and Enterprise plans were to follow.

**December 15.** An update added to the same entry reported that Claude Science was now also available in Claude on eligible Team and Enterprise plans. That availability carries a condition, because an Owner has to turn it on.

**December 16, 2026.** According to the December 2 entry, existing users of the standalone app could keep using it where it was installed until this date, unless they were on an Enterprise plan.

**January 8, 2027.** Existing users on Enterprise plans were given this later cutoff for the standalone app.

For the period after each cutoff, the entry said that users can use Claude Science once it is available to them in Claude. The December 15 update arrived one day before the earlier of the two deadlines.